Create Workspace Member, the Claude API's beta endpoint for adding a user to a Workspace, answers a successful request with HTTP status 200 and a JSON description of the new member:

```json
{
  "type": "workspace_member",
  "user_id": "user_01WxYzAbCdEfGhJkMnPqRsTu",
  "workspace_id": "wrkspc_01AbCdEfGhJkLmNpQrStUvWx",
  "workspace_role": "workspace_admin"
}
```

In this example, the user's ID starts with `user_`, the Workspace's ID starts with `wrkspc_`, and the member holds the `workspace_admin` role.